`/one-pager`, the Investment Banking plugin's command for one-page company strip profiles in Anthropic's anthropics/financial-services repository, sets three formatting rules for the slide beyond its quadrant layout. The slide uses a 4:3 aspect ratio, specified as 10" x 7.5". The colors applied are the company's brand colors. Section headers on the slide include accent bars.